Project sharing on Team and Enterprise plans lets teammates start their own Claude Science chats from the same files and instructions. Open the project in Claude and select **Share**. When creating a project that you intend to share, you may see a **Project coordinator** switch. Turn it off, because Claude Science doesn't work with it in shared projects yet.